`iterations` is the per-iteration token usage breakdown in the `BetaUsage` object of the Claude beta Messages API.

```
iterations: BetaIterationsUsage or null
```

Each entry stands for one sampling iteration and carries its own input and output token counts and cache statistics. Entries are discriminated by `type`. There are four entry types: `BetaMessageIterationUsage` for a sampling iteration, `BetaCompactionIterationUsage` for a compaction iteration, `BetaAdvisorMessageIterationUsage` for an advisor sub-inference iteration, and `BetaFallbackMessageIterationUsage` for the fallback-model attempt of a server-side fallback request.